**Q: I assume I need an if-statement so that `extractFromBunfs()` only runs in my compiled Bun executable and not while I'm developing. How do I detect which mode I'm in?**

You don't need the branch. `extractFromBunfs()`, which the TypeScript Agent SDK exports from `@anthropic-ai/claude-agent-sdk/extract`, handles both cases itself.

Inside an executable made with `bun build --compile`, it copies the embedded Claude Code binary out of the virtual filesystem into a per-user temp directory and returns the real path. Outside a compiled executable, it hands back the input path unchanged. The same lines therefore run unmodified in development and in the compiled build:

```typescript
import binPath from "@anthropic-ai/claude-agent-sdk-darwin-arm64/claude" with { type: "file" };
import { extractFromBunfs } from "@anthropic-ai/claude-agent-sdk/extract";

const cliPath = extractFromBunfs(binPath);
```

That import is for macOS on Apple Silicon. Pass `cliPath` to the `pathToClaudeCodeExecutable` option.